# Virtual Puppet Theater: A Browser Puppet Show Driven by Claude Opus 4.7

Virtual Puppet Theater won the Most Creative Use of Opus 4.7 prize at Anthropic's Built with Opus 4.7 Claude Code hackathon, whose winners were profiled on June 15, 2026. Full stack developer Rene Hangstrup Møller built it because Opus 4.7's spatial reasoning capabilities intrigued him.

The app runs in a browser and converts webcam video and voice into an interactive puppet show. One animated puppet mirrors the user's movements in real time. A second puppet, an AI-driven companion, banters with the user. Spoken prompts can change the scenery and spawn 3D props on the fly.

Several components produce this effect. The foundation is Bun, Vite and TypeScript. MediaPipe hand tracking runs in WASM (WebAssembly), and Three.js renders the stage in 3D at 60 fps. A small WebSocket server reaches Claude Opus 4.7 through the Anthropic SDK, and that connection drives the companion's dialogue and generates the props. Voice comes in through the Web Speech API and goes out through ElevenLabs, with browser speech synthesis as the fallback. The visual output relies on Opus 4.7's spatial reasoning, refined through a feedback loop based on screenshots.

Open-ended play is the only objective, and Møller said he had no product plans. He tested it with his youngest son: "Seeing him interact with the puppet, describe scenes, and giggle at the responses was really the only user validation I needed." The source code is on GitHub under MIT licensing.

The demo video caused the deadline pressure. Møller created and edited it with Claude and Hyperframes, and he told other builders, "It takes way longer than you think to produce a 3-minute video."